Deleting a named set of access that Claude uses in Slack, which Claude Tag calls a Bundle, is possible in exactly one place: claude.ai. That is also where organization owners and Claude Tag admins can create Bundles. Attaching a Bundle to a channel or workspace, detaching it, and editing parts of it can all be done from code with the Claude Tag API, a beta offered to Claude Enterprise organizations only.